**What is Tineo, and why does it show up in the Claude marketplace?**

Tineo is a travel-planning service, and it is listed in the Claude marketplace as a plugin that links a Tineo account to Claude. Once the two are connected, you can use Claude to review your trips, flights, hotels and activities, and to add or update itinerary details. An itinerary here means the organized record of a trip's plans, which Tineo lets you share with friends. A Tineo account is required. Any change made through Claude updates the Tineo itinerary only; it does not book, cancel or change reservations with travel providers, and it does not charge your card.